**I'm writing the task prompt and need to tell the agent where its input sits. How do I work out the real sandbox location from the path I pass at session creation?**

Prefix it with `/mnt/session/uploads`. In Claude Managed Agents (beta), the `mount_path` of a file resource should be absolute, starting with `/`, but it is rooted under the session's uploads directory and not at the top of the sandbox filesystem. In Python:

```python
session = client.beta.sessions.create(
    agent=agent.id,
    environment_id=environment.id,
    resources=[
        {"type": "file", "file_id": file.id, "mount_path": "/data.csv"},
    ],
)
```

Here `file` is an earlier Files API upload. The agent reads it at `/mnt/session/uploads/data.csv`, so that full path belongs in your prompt, not `/data.csv`. The mounted file is a read-only copy. On Amazon Bedrock, sessions get files without the Files API.